Policy does not answer every question a teacher meets when using AI. Some situations fall into gray areas where the rules are silent or unclear, and the teacher has to rely on pedagogical and ethical judgment to decide. AI Fluency for K-12 Educators, a course on Claude Academy, counts that judgment as part of what responsible AI use means. In its lesson on ethics, rule-following alone is described as not enough, and navigating the uncovered cases is left to the educator.